When a separate Go project needs to use a local version of Anthropic's library, built from source, the change is made in that project's `go.mod` file. A replace directive maps the module `github.com/anthropics/anthropic-sdk-go/v2` to the local directory, and one command can write it:

```sh
$ go mod edit -replace github.com/anthropics/anthropic-sdk-go/v2=/path/to/anthropic-sdk-go
```

The contributing guide of the Anthropic SDK for Go gives this method for using the repository from source.